Chapter 06 of Anthropic's "The Complete Guide to Building Skills for Claude" is titled "Patterns and troubleshooting". It describes five patterns for structuring a skill: sequential workflow orchestration, multi-MCP coordination, iterative refinement, context-aware tool selection, and domain-specific intelligence. According to the guide, these patterns emerged from skills created by early adopters and internal teams. Anthropic presents them as common approaches it has seen work well, and says explicitly that they are not prescriptive templates.